**Q: Will Claude check with me before it touches anything in my Google Drive?**

Not for searching and reading. By default, once the Google Drive connector is connected, Claude looks through and reads your files without asking. For changes, such as creating a file or sharing one that Claude created, it depends on your settings. To approve each change yourself, review three places before you request one:

* **Permission mode**, if your message box has it: select **Manual**.
* **Tool permissions** on the connector's page: tools that make changes begin at **Needs approval**.
* **Scheduled tasks**: every task has its own approval mode, so set any task that uses Google Drive to **Manual**.

Do this first, because in some settings, such as **Auto**, Claude can create files, and share, move, or trash files it created, without asking.